A research engineer hooked up the group's Linux server to Claude Science in November 2026 and has used it since for analyses that only read data. Now she wants Claude to save cleaned tables straight into a data folder.

The connection date matters here. For a Linux machine connected with remote control (the one-command HTTPS connection) on or before December 17, 2026, there is a step to take before code can change files: run the **Add compute** command on the machine again and answer yes to the questions. She gets the command at claude.ai/science by selecting **Add compute** under **Remote compute**.

Then she asks Claude to save files in the folder and chooses how much to allow: **Read and write** access for every chat on that machine, or one folder in one chat. Either way, code can change and delete files with no undo.